The SDK session tool runner for Claude Managed Agents, which executes custom tool calls in Python, TypeScript and Go applications, repeats work that a crash cut off. If the process dies while a custom tool is running, that tool runs again. A single call from the agent can therefore lead to more than one execution of your code, so each custom tool given to the runner should be written so that repeating it is safe.